Tomás builds a study app where students upload a chapter and then ask several questions about it. He added a cache breakpoint to the chapter's text block, sent one test request to Claude, and was puzzled that the first request showed no benefit from reusing anything.

That matches how Claude prompt caching works. The initial request writes to the cache: Claude processes the chapter and stores the work. Follow-up requests then read that previously processed work from the cache instead of reprocessing it. To see the effect, Tomás needs to send a second request whose content up to and including the breakpoint (`"cache_control": {"type": "ephemeral"}`) is identical to the first. Claude Academy's course on Claude with Google Cloud's Vertex AI gives the cache a 5-minute life, so the second request should follow within that window.